**Q: I've been building Claude Code plugins for a while and want to go beyond plugin-dev's own MCP guidance. Which outside docs and packages does it send people to?**

The mcp-integration skill in the plugin-dev plugin lists these as external resources for the Model Context Protocol (MCP). The official MCP docs are at https://modelcontextprotocol.io/. The Claude Code MCP docs are at https://docs.claude.com/en/docs/claude-code/mcp. The MCP SDK is the package `@modelcontextprotocol/sdk`. In the same list, the skill adds a note on testing, which says to use `claude --debug` and the `/mcp` command. These pointers sit alongside the skill's own bundled material in its `references/` and `examples/` directories.